Health checks at a landscaping-quote platform consist of sending a test prompt for each client and confirming that a reply comes back. One client is on a no-retention arrangement, and the developer assumes a reply proves the arrangement still stands.

A reply proves no such thing. On Claude Platform, Anthropic can decline or withdraw zero data retention (ZDR) for a customer the platform marked, and the workspace for ZDR traffic might keep serving them with no error.

ZDR has its own terms and its own workspace, yet it uses the same mark as Enterprise Frontier Safeguards (EFS). The client's status therefore appears in `programs.efs.status` (`Programs.Efs.Status` in C# and Go), even though the client gets ZDR instead of EFS. The developer should track that status on a schedule. It doesn't show every refusal, so ZDR must also stop whenever Anthropic says so.